"Last changed: 2 minutes ago" appears beside one credential on a ticket-resale site's admin page after every deploy, though nobody has rotated anything. The channel settings next to it keep their old dates.

The deploy pushes its full configuration through the Claude Tag API, which is in beta and limited to Claude Enterprise organizations. In that API, a request that alters nothing writes nothing, which explains the stable dates. The exception is a request that sends a credential's secret: it always moves the credential's `updated_at`, even when the secret is the same as before. The field is `updatedAt` in the Java and PHP SDKs and `UpdatedAt` in C# and Go.

To keep the timestamp meaningful, the deploy should send the secret only when it has a new one. Otherwise the page can't treat a newer `updated_at` as evidence of rotation.